`customize.video.viewSizes.default` is the option that sets the initial size of the meeting video in Zoom Meeting SDK Web Component View, the embeddable form of the SDK. It takes an object with `width` and `height`, and it is passed to `client.init()` next to `zoomAppRoot`, the container element that holds the meeting. The Zoom plugin's Component View skill uses 1000 by 600 as its example.

```javascript
await client.init({
  zoomAppRoot: element,
  customize: {
    video: {
      viewSizes: {
        default: { width: 1000, height: 600 }
      }
    }
  }
});
```